When a question about what the Claude API costs remains unanswered by Anthropic's published pricing information, the next step is an email to Anthropic support. For example, a developer may still be unsure how a pricing rule applies to their usage. Further pricing questions of that kind can be sent to support@anthropic.com.